**If a skill in my mounted repo has the same name as one attached to the agent, which wins in Managed Agents? I'm guessing the repo copy overrides it.**

Neither overrides the other. In Claude Managed Agents, skills discovered in the root `.claude/skills` directory of a `github_repository` resource coexist with skills attached through the agent's `skills` array. When a repository skill shares its name with an attached skill, both are available, and each is announced to the agent with its own path.

The same rule covers two mounted repositories that each contain a skill of the same name: both stay available under their separate paths. Reusing a name in your repository therefore doesn't replace or hide an attached skill.